After a travel-booking startup moved its itinerary builder from `claude-sonnet-4-6` to `claude-sonnet-5`, every request began failing with `400 invalid_request_error`. The only other model in the request was `claude-opus-4-6`, which the builder consulted for route planning.

That consultation uses the Claude API's advisor tool (beta `advisor-tool-2026-03-01`), where the request's `model` is the executor that does most of the writing and the tool's `model` is the advisor that guides it. Valid advisors depend on the executor. For `claude-sonnet-5` and `claude-haiku-5-5` executors, `claude-opus-4-6` and `claude-sonnet-4-6` are not valid advisors.

Those two executors accept `claude-mythos-5-2`, `claude-fable-5-2`, `claude-mythos-5-1`, `claude-fable-5-1`, `claude-mythos-5`, `claude-fable-5`, `claude-opus-5-6`, `claude-sonnet-5-6`, `claude-opus-5-5`, `claude-opus-5`, `claude-opus-4-8`, `claude-opus-4-7`, `claude-sonnet-5-5`, `claude-sonnet-5`, or `claude-haiku-5-5`. Choosing one of them fixes the pairing:

```json
{"type": "advisor_20260301", "name": "advisor", "model": "claude-opus-4-7"}
```